**Why a Console organization list isn't enforced in Claude Desktop**

An allowed list of Claude Console organizations can go unenforced on Claude Desktop 5.11492.0 or later because of how the enforcement key was delivered. Setting it through the admin console or a bootstrap server has no effect. Writing it to the Windows registry with a value type that the app skips also fails, because the app regards such a key as unset. The key is `enforceConsoleSignInOrgList`, and it has to sit in the same managed profile as the organization IDs in `forceLoginOrgUUID`.